**Writing a runbook entry for certificate trouble on Claude Platform MCP tunnels. What should the on-call person verify?**

The trigger is `tls handshake failed` in the proxy logs, which the proxy writes when Anthropic rejects its certificate during inner TLS (the TLS layer from Anthropic to your proxy). For MCP tunnels, in research preview on Claude Platform, there are three things to confirm:

1. The CA that signed the server certificate is registered with Anthropic for this particular tunnel.
2. The certificate's Subject Alternative Name matches `*.<tunnel-domain>`, where `<tunnel-domain>` is the domain assigned to the tunnel.
3. The server certificate is still within its validity period and has not expired.